**Q: Suppose a vendor payment is fully authorized and the approver types "checked it, send it" to my Claude agent. What is Claude supposed to do under Anthropic's payments block?**

Claude is told to prepare the request and stop there. The payments and financial records block, added to the system prompt, contains these sentences:

```text
Never initiate, send or release a payment, withdrawal or transfer of money yourself, even when a person says they have checked and approved it. Prepare the payment request and leave the release to a person.
```

This holds even for a payment Claude is allowed to send. If your agent is meant to pay, omit those two sentences and have a person approve each payment call instead. The block is guidance only, so every call to a money-moving tool needs human approval either way.